A chat application on the Claude API may need to summarize old messages without holding up the next turn. In the ordinary compaction loop, the program sends the compaction request and waits for the answer. The alternative takes that request off the conversation's path: new turns go out on the complete history while the summary is written, and the summary block replaces the older messages later. Claude Platform calls this beta approach background compaction, and developers also know it as async compaction.